Suppose a Claude Enterprise integration that has only read the Activity Feed with `read:compliance_activities` now has to read chats through the Compliance API, which takes `read:compliance_user_data`. You cannot add that permission to the credential it already uses. Make a replacement carrying the desired scopes first, and delete the earlier one afterward. Replacement is the route because a Compliance Access Key's scopes are fixed when the key is created.